Long conversations with a student-housing agency's leasing assistant resend the same instructions and chat history every turn, at full price. Prompt caching on the Claude API addresses this: cache breakpoints mark the repeated prefix so later requests read it from the cache.

A layout with measured results uses two breakpoints, one on the system prompt and one on the latest message. On September 8, 2026, Anthropic toggled only those breakpoints for Claude Sonnet 5 at default effort on all 114 tau2-bench retail tasks, three runs each way. Cost per task dropped 72%, from $0.223 USD to $0.062 USD. The pass rate went from 79.2% to 76.0%, and no cached run beat an uncached one. That gap, under 4 tasks, sits inside the spread of identical cached runs (85 to 93 of 114), so it was too small to measure at this sample size.